**Q: Can't accept the EFS terms. Page says setup isn't open for this org. Reapply?**

A new application isn't the next step, because your company is already approved. In Anthropic's Verification Portal, the status **Setup isn't open for this organization yet** on an Enterprise Frontier Safeguards (EFS, in beta) application means two things together: Anthropic approved you, and this particular organization can't accept the terms. The action for it is to click **Contact support**.

Don't confuse it with **Not eligible yet**, which is worded similarly. That status appears when Anthropic didn't approve the application or when the approval ended, and it's the one that can offer **Apply again**.